**Deleting files through PowerShell or `cmd` in Claude Code**

Not every deletion in Claude Code goes through the same inspection. The critical-path check, which protects directories like your home directory and the filesystem root, is defined for `rm` and `rmdir`. When Claude removes something with a PowerShell command or a `cmd` command instead, a distinct set of checks applies. Those separate checks cover PowerShell's `Remove-Item` and the removal built-ins of `cmd`.